Defining tools is the step in Claude Platform's tool use where a developer describes the tools that Claude can call. It has three parts. The first is specifying tool schemas, the second is writing effective descriptions, and the third is controlling when Claude calls the tools. Running a tool after Claude calls it is a different job, which the beta tool runner in Anthropic's SDKs can do automatically.